# Chat Projects and Coordinated Projects Compared (Claude Compliance API)

Project details in the Claude Compliance API describe two kinds of project, and the boolean `is_coordinated` tells them apart. When it is false, the project's conversations are chats. When it is true, they are remote sessions. Several other fields change their meaning or range of values with this flag.

| Field | `is_coordinated` is false | `is_coordinated` is true |
|---|---|---|
| `chats_count` | Counts the project's chats | Counts its remote sessions, up to 5,000 |
| `is_private` | True or false | Always true |
| `deleted_at` | Time of deletion by an end user, otherwise null | Always null |
| `updated_at` | Last update timestamp | Moves only when the project's own record changes |

The visibility flag works as follows. An `is_private` value of false makes the project visible to all organization members, while true limits access to the creator and specified collaborators. A coordinated project is therefore always of the limited kind.

The update timestamp needs care in the coordinated case. A message in one of the project's sessions does not move `updated_at`, so that field does not show the time of the latest session message.

The identifier is the wrong place to look for this distinction. A project's `id` is opaque, and more than one prefix is in use (`claude_proj_` and `chan_`). Identifiers should be compared as whole strings, and the kind of project should be read from `is_coordinated`.